A platform engineer at an online retailer has written a lookup function for an AI assistant and wants its registration to declare that it only reads data and destroys nothing. In Anthropic's mcp-builder Python guide (anthropics/skills repository), the example server states this through annotations passed to the `@mcp.tool` decorator, which registers a function as an MCP tool:

```python
@mcp.tool(
    name="example_search_users",
    annotations={
        "title": "Search Example Users",
        "readOnlyHint": True,
        "destructiveHint": False,
        "idempotentHint": True,
        "openWorldHint": True
    }
)
async def example_search_users(params: UserSearchInput) -> str:
    ...
```

There are five annotations: a title and four hints, of which only `destructiveHint` is `False`. The tool is an `async def` that takes a single argument, `params`, typed as the Pydantic model `UserSearchInput`, and it returns `str`. Its name carries the service prefix `example_`, matching the guide's advice for avoiding naming conflicts.